An `Anthropic::Errors::Error` stops Farid's property-management agent at the point where he hands Claude a new set of tools. His Ruby code edits the runner's parameters mid-run, using two of his own tool classes:

```ruby
runner.each_message do |message|
  runner.params.update(tools: [FindTenant.new, ScheduleRepair.new])
end
```

The Anthropic Ruby SDK's beta tool runner (`client.beta.messages.tool_runner`) keeps its conversation in a message thread by default. On a message thread, changing `tools:` through `#params` makes the runner raise that error.

Farid has two ways forward. Passing `thread: false` to `tool_runner` sends the whole history with every request, and changing `tools:` through `#params` then works, though it misses the prompt cache. Alternatively, he can pass `betas: ["inline-tools-2026-09-15"]` and call `#add_tools` or `#remove_tools`, which send the change as a message and leave `tools:` as first passed.